**Q: MCP is what Claude can do, skills are how it should do it. Fair summary?**

Yes, and it is nearly the wording in Anthropic's "Complete Guide to Building Skills for Claude". The guide labels MCP as connectivity: it connects Claude to a service such as Notion, Asana or Linear, and provides real-time data access and tool invocation. It sums this up as "What Claude can do." Skills are labeled as knowledge: they teach Claude how to use the service effectively, and they capture workflows and best practices. The guide's summary for skills is "How Claude should do it." A skill here is a folder of instructions built around a `SKILL.md` file.